**Who answers a district's Claude for Teachers setup questions**

An administrator who gets stuck while creating a Claude for Teachers organization for a US K-12 school or district should take the question to Claude Support. The same applies to problems with the application itself. Districts that work with an Anthropic account team have a second route for procurement paperwork, security reviews, or multi-organization setups, but general setup questions go to Support, through the Help Center article at https://support.claude.com/en/articles/9015913-how-to-get-support.